**Can a wildcard save me typing in a GitHub Actions issuer entry?**

*Our CI calls a self-hosted Claude Managed Agents server, and I'd like a short config.*

No. GitHub Actions signs every customer's tokens under one issuer URL, so your `roles` entries alone keep outsiders out. Write each value that only your own callers hold as a quoted `group`, without `*` or `?`:

```yaml
groups_claim: repository_owner_id
roles:
  - group: "1234567"
    role: user
```

Replace the placeholder number with your real value, delete every other `roles` entry, and leave `default_role` unset. The same rules hold for any identity provider that other organizations share.

If your own authorization service replaces the built-in roles, the server ignores `roles`, and that service has to refuse outsiders.